Re-encoding an earlier image so that its bytes differ may look harmless, as may trimming an old tool result or normalizing a value in a past `tool_use.input`. On Claude API models such as Claude Mythos 5.2 and Opus 5.5+, each of these rewrites the conversation that later `thinking` blocks were signed against. Only specific cases are overlooked, tool order and whitespace-only text blocks among them, and any other difference is treated as an edit by the preserved-thinking check.